Whoever manages connectors for a plant's Claude account is the person who registers a vendor's MCP address as a custom connector in Claude. That statement, together with the address and what it needs, is what Claude is told to provide on registration. A menu path or a line such as "ask your admin to enable it" would be invented, because the table in `reference/known-systems.md` does not say how registration works. The restriction belongs to the `custom-connector` skill of Anthropic's Claude for Manufacturing plugin.